Claude Platform on AWS, when saved as the inference provider for Claude Desktop on 3P in the Enterprise Admin Console, leaves out two products that the console might also manage. Claude Code outside Claude Desktop doesn't use the connection: it relies on the provider and credentials that the computer sets, and it doesn't start if the computer sets no provider. The Claude for Microsoft 365 add-in can't connect through it. Find out whether your organization manages either product from the console before you save.